**Which dashboard charts cover unified usage**

A learning-and-development manager at an insurance broker wants to see who is sending messages in the merged chat and Cowork experience, what it costs by model, and which skills people favor there.

Most of that is in the Enterprise analytics dashboard, where the new unified Claude experience is listed as "Chat and Cowork unified." She can pick it in four charts: Active users, Active members, Total spend, and Spend by model. For per-person activity, the See all members table on the Overview page has a "Messages in Chat and Cowork unified" column.

Her third question isn't answered by the ranking cards. The Top connectors and Top skills cards don't include Chat and Cowork unified yet, so she shouldn't read them as reflecting members' work in the unified experience.